An incident commander at an online retailer needs the payments team pulled in, needs stakeholders told what is happening, and later wants to check whether someone had already asked for help.

Two PagerDuty endpoints in the `pagerduty-api` skill of Anthropic's `claude-tag-plugins` repository cover the first two needs. `POST /incidents/{id}/responder_requests` adds responders, targeting either a user or an escalation policy:

```
{"requester_id","message","responder_request_targets":[{"responder_request_target":{"id","type":"user_reference"|"escalation_policy_reference"}}]}
```

`POST /incidents/{id}/status_updates` sends a status update to subscribers, if Status Dashboard is enabled.

Neither path has a GET. To look back, the commander reads the incident's log entries with `GET /incidents/{id}/log_entries`. Past responder requests show up there as `responder_request_log_entry`, and past updates appear as `status_update_log_entry`.